For meeting bots, scheduled meetings and participants, the tool names are `open_meeting_bot`, `list_scheduled_meetings`, `cancel_scheduled_bot` and `get_meeting_participants`. For automations, they are `create_automation`, `list_automations` and `get_automation_run`. These seven tools belong to the Scriptivox plugin in the Claude marketplace, which can send a bot to record calls on Zoom, Google Meet, Teams or Webex and transcribe them.